Copies that other people made of a publicly released interview may survive a deletion request, since they could have taken the transcript from Anthropic's public repository before it was removed. A participant who consented to public release therefore gets no guarantee that all copies disappear. What Anthropic does delete on request is the transcript in its internal stores and, where release was consented to, in the public repository. These terms govern Anthropic Interviewer, the survey tool on consumer Claude products, for sessions finished on September 29, 2026 or later.